# Briefing: where a change belongs in the anthropic-sdk-php repository

Several rules in REVIEW.md, the code review instructions for the Anthropic SDK for PHP, deal with a change that lands in the wrong place or in too few places. The file sorts issues into those reported as "Important", together with functional bugs, and those left unreported.

**Generated files.** `src/Core/Concerns/SdkModel.php` and `src/Core/Conversion/` come from the repository's generator, and reviewers report any change to them as Important. Most of REVIEW.md comes from the generator too. Only the section "This repository's own rules" takes rules for hand-written code, and edits elsewhere in the file belong in the generator.

**Paired platform services.** A file in `src/Foundry/Services/` may have a `Mantle` counterpart in `src/Bedrock/Services/`. Changing one without the other, in either direction, is Important unless the platforms differ on that point.

**Duplicated logic.** More generally, fixing one copy of logic that exists more than once is Important.

**Lists that mirror generated code.** Hand-written code sometimes lists fields, variants or names that generated code also carries. Where missing a member would cause a bug, the list is Important if no tripwire test covers it.

**Tests.** Every behavior change needs a test that fails before the change and passes after; one without such a test is Important. Location matters as well. Adding a new test file for a class that already has one is reported, while a class under `src/Lib/<Area>/` that has no test file gets one under `tests/Lib/<Area>/`.